**If I push a new version of our org's plugin via the Claude API, members get it as the served version, right?**

Yes, unless the Plugin's served version has been pinned. Create Plugin Version adds a version to an organization-owned Plugin from the files you upload:

```
POST /v1/organizations/plugins/{plugin_id}/versions
```

On an unpinned Plugin, the upload becomes the version served to members. Pinning happens when someone calls Update Plugin (`POST /v1/organizations/plugins/{plugin_id}`) to choose which stored version is served, for example during a rollback. On a pinned Plugin, the new version is stored but members keep receiving the pinned one, and pinning cannot currently be undone in the API or in claude.ai.